A sales operations lead wants an assistant that drafts proposal decks, and finance wants one for spreadsheets. Before asking for budget, he needs a reported figure for how long one such purpose-built agent takes to roll out.

Rakuten's reported figure is a week. Yusuke Kaji, General Manager of AI for Business at Rakuten, told Anthropic that with Claude Managed Agents, Anthropic's APIs for cloud-hosted agents, the company deployed each specialist agent within a week. These agents managed long-running tasks in five areas: engineering, product, sales, marketing and finance. Their output included apps, proposal decks and spreadsheets, all generated in sandboxed environments. Kaji explained that Managed Agents let Rakuten scale safely without building agentic infrastructure itself. The one-week figure describes Rakuten's own experience as Kaji reported it.